Eligibility of a feature for zero data retention doesn't settle the question for every model used with it. Claude Opus 5.6, like other Covered Models, calls for 30 days of retention unless the organization has qualified to use these models with zero data retention, and acting as the guiding model for another Claude model brings no exemption. So the choice of advisor model deserves a check even though the beta advisor tool on Claude Platform is itself eligible.